A Python client that must survive dropped connections to a Claude Managed Agents session can wrap its event reading in a generator and call that generator again on every reconnect:

```python
def connect_with_consolidation(client, session_id):
    # Stream first, then history
    stream = client.beta.sessions.events.stream(session_id=session_id)
    history = client.beta.sessions.events.list(session_id=session_id)

    seen = set()
    for ev in history:
        if not ev.processed_at:
            continue  # still queued
        seen.add(ev.id)
        yield ev
    for ev in stream:
        if ev.id not in seen:
            seen.add(ev.id)
            yield ev
```

Processed past events come out first, followed by live ones whose IDs are new. Because the SSE stream never replays, the history fetch fills the gap. This Python SDK code is the consolidation pattern.